Better factual accuracy can come from giving a language model like Claude evidence that lies outside its training data. This helps when answers must be current, must draw on a specialized field, or must cite their sources explicitly. How well it works is tied to two things: whether the external knowledge base is relevant and of good quality, and whether the material pulled from it at runtime is too. The technique is known as retrieval augmented generation, or RAG.